The Mapbox connector, according to its listing in the Claude marketplace, lets users create an immersive 3D map from a description. The user names a place and a mood, and the listing's example is the Monza circuit at dusk. The result it describes is an interactive 3D scene with a camera that orbits the track.